**I run an online store. Does Chatbase have anything for Shopify?**

At the time of Anthropic's case study, Chatbase was expanding into Shopify integrations for its e-commerce customers. The goal was to let the AI agents on its Claude-powered support platform serve as shopping assistants. The case study described this as work in progress, so it does not establish that the integrations were finished or what they covered. It presented the Shopify expansion as a demonstration that the Chatbase platform can adapt to different business needs through simple instruction changes.